**Where do I find Claude's courses these days? Is there one site for all of it?**

Yes, there is one site. Claude Academy is generally available at academy.claude.com, and it gathers the material for learning Claude and AI in a single place on the web. You will find three things there: courses, tutorials and completion badges. The Claude changelog announced the release under the title "Claude Academy is now available" and listed it as a Claude product update. Someone who wants to study Claude, or AI more broadly, can open academy.claude.com in a browser and start from there.